**Building a cost spreadsheet here. Is tokens times the listed Claude fast mode rate enough, or am I missing columns?**

You may be missing two. The listed price for fast mode (Claude's `speed: "fast"` option for higher output throughput) is a base figure, for example $8 USD / MTok input and $40 USD / MTok output on Claude Opus 5.5. Two adjustments are applied on top of it:

- **Prompt caching multipliers**, relevant if your requests use the prompt cache.
- **The data residency multiplier**, relevant if it applies to your requests.

In the spreadsheet, start from the fast mode price, not the standard price, and then apply those multipliers. Anthropic's Pricing page has the complete details. If you run on Claude Models on Google Cloud (Google managed), use Google Cloud's fast mode prices, since Google Cloud sets them.